**What `data` contains in an `ids[]` response**

`data` holds the files returned by a Claude Files API list request. When the request names specific files through `ids[]` query parameters, an ID that doesn't resolve to a file in your workspace is left out of `data`, and the API returns no error for it. A successful response therefore doesn't confirm that every requested file was found. Comparing the two sets of IDs reveals the omissions. In plain Python, with the requested and returned IDs collected in lists:

```python
missing_ids = set(requested_ids) - set(returned_ids)
```